**Trying to make the Ed25519 verification file for MCP Registry HTTP auth on my Mac, and openssl says "Algorithm Ed25519 not found". What are the right commands?**

These commands create the key pair and the `mcp-registry-auth` file:

```bash
openssl genpkey -algorithm Ed25519 -out key.pem

PUBLIC_KEY="$(openssl pkey -in key.pem -pubout -outform DER | tail -c 32 | base64)"
echo "v=MCPv1; k=ed25519; p=${PUBLIC_KEY}" > mcp-registry-auth
```

Your error comes from the binary. Ed25519 needs OpenSSL 3.0 or later, and macOS's system `openssl` is LibreSSL, which lacks Ed25519 support in `genpkey`. Run `brew install openssl@3`, then replace `openssl` above with `/opt/homebrew/opt/openssl@3/bin/openssl` (Apple Silicon) or `/usr/local/opt/openssl@3/bin/openssl` (Intel). Next, host the file at `/.well-known/mcp-registry-auth` on your domain. The official MCP Registry is in preview.